A coding assistant's interface needs to show a small "asked for a second opinion" marker whenever the fast model consults the stronger one. The product uses the advisor tool in the Claude Messages API (beta header `advisor-tool-2026-03-01`), so the evidence is in the assistant's `content`. A successful call adds two blocks in a fixed order, shown here for a Claude Opus 4.8 advisor:

```json
[
  {"type": "server_tool_use", "id": "srvtoolu_abc123", "name": "advisor", "input": {}},
  {
    "type": "advisor_tool_result",
    "tool_use_id": "srvtoolu_abc123",
    "content": {"type": "advisor_result", "text": "Use a channel-based coordination pattern..."}
  }
]
```

The `server_tool_use` block, named `"advisor"` and with an empty `input`, records that the executor (the model doing the task) made the call. The `advisor_tool_result` block follows and holds the advice in its `content`. The interface can link the two by matching `tool_use_id` to the first block's `id`.